Because the Claude API is the party rejecting the request, a 400 or 403 sandbox-restriction error in a `limited` Claude Managed Agents cloud sandbox survives any change to the environment's hostname list. An example is the 403 reading `Access restricted by network policy. Contact IT Administrator.` What resolves such an error is running the call somewhere other than the sandbox. The hostname setting that developers may be tempted to edit is `allowed_hosts` (Java and PHP: `allowedHosts`; C# and Go: `AllowedHosts`). Managed Agents is a beta feature that uses the `managed-agents-2026-04-01` header.